**A single role grant for a Google Cloud self-hosted worker**

Assembling permissions one by one isn't necessary for a Claude Managed Agents (beta) self-hosted worker on Claude Models on Google Cloud (Anthropic managed), because one role includes them all. A precaution comes with it: the agent's tool calls should have no access to the credentials that the worker authenticates with. The role, granted on the project to the Google Cloud identity your worker uses, is `roles/claude.user`.